**Q:** Go, Claude API, code execution tool turned on. `response.Content` is a mix of things. What types do I switch on?

**A:** Three block types cover code execution in the Anthropic Go SDK. Range over `response.Content`, call `AsAny()` on each block, and type-switch on the result:

```go
for _, block := range response.Content {
    switch b := block.AsAny().(type) {
    case anthropic.ServerToolUseBlock:
        fmt.Println("tool:", b.Name)
    case anthropic.BashCodeExecutionToolResultBlock:
        fmt.Println("bash result type:", b.Content.Type)
    case anthropic.CodeExecutionToolResultBlock:
        fmt.Println("result type:", b.Content.Type)
    }
}
```

`ServerToolUseBlock` describes the call itself, and the other two carry its output. `CodeExecutionTool20260521Param` (non-beta, on `client.Messages.New`) returns the bash variant. Keep the third case anyway: when another tool in the request lists code execution in its `AllowedCallers`, as `web_search_20260209` and later do by default, output can arrive as a `CodeExecutionToolResultBlock` instead.